# Design note: what Claude Tag's boundaries contain and what they don't

A rollout of Claude Tag, which is Claude in Slack channels, involves several boundaries that are easy to confuse.

**Credentials follow placement.** A bundle groups access, but grouping isolates nothing. Apply a bundle of finance credentials to a single private channel, and sessions in all other channels run as though it doesn't exist. Apply it to a workspace or to all of Slack, and each channel beneath that scope receives it.

**Posting follows the origin.** Asked in one channel to post into another, Claude uses the access and instructions of the channel where the request was made, not those of the destination. Private channels are closed both ways: Claude doesn't post elsewhere from one, and no request made elsewhere gets it to post into one.

**Knowledge crosses credential lines.** Workspace notes that Claude saves from a public channel are read by sessions in every channel of that workspace. Claude can also search public channels by keyword without being added to them, just as any workspace member can.

**Self-hosting moves the traffic, not the transcript.** A self-hosted Agent Proxy runs in the organization's own network and carries the outbound traffic of sessions in a self-hosted environment. It consults Anthropic on how to handle the requests it checks, adds credentials for the request's host, and forwards from that network. It is in public beta, has documented limits to check before setup, and is distinct from the Agent Proxy that Anthropic runs for Anthropic-hosted environments.

What Claude reads and writes in a session reaches Anthropic whether or not this proxy is used, for example in the session's transcript. For Claude Tag sessions, and the sessions and routines they start, Anthropic can also keep network events for requests through the proxy, on a best-effort basis.